To keep a PNG copy of a board you built with Claude, start from the "Share" button, open "Export," and pick PNG. Pictures and videos can be added to a board, but a whole board cannot be brought in from a file. These rules for saving and adding files apply to Claude Whiteboards, the shared board feature that is currently in beta.